**Heard at a meetup that Claude can onboard brand-new users for my app right when they add my connector. True, and is it generally available?**

The first part is true. With sign-up from a connector, someone who has no account with your application can create one with Claude while adding your connector, by choosing **Continue with Claude** in a dialog box that Claude shows.

It isn't generally available, though. The feature is part of signing in with Claude, which is a Beta Service, meaning prerelease software. Its endpoints, parameters and behavior can change during the beta, and it might not be suitable for production use, so weigh that before you make it a path that your customers depend on.